**Q: Is tracking deprecation per feature something MCP made up, or do other projects work this way?**

Other projects do it too, and SEP-2596, the Model Context Protocol's feature lifecycle policy created 2026-04-17, points to three of them. The first is the Kubernetes deprecation policy and the second is the Node.js deprecation cycle. The third is IETF practice, with RFC 8996 as the example: that RFC deprecates TLS 1.0 and TLS 1.1 within the TLS protocol family. Each of the three maintains deprecation rules for individual features next to its release versioning. SEP-2596 (a SEP is an MCP specification proposal) uses them to support giving MCP features a lifecycle that is separate from the Draft, Current and Final states of a specification revision.